`POST /v1/organizations/tunnels/{tunnel_id}/reveal_token`, the Claude Admin API's Reveal Tunnel Token endpoint for MCP tunnels, is deprecated and superseded by `/v1/tunnels` on the Claude API. A new integration should call `/v1/tunnels` instead. Those calls use the header `anthropic-beta: mcp-tunnels-2026-06-22` and a WIF token that carries the `workspace:manage_tunnels` scope. The older endpoint will be removed after a migration window.